An insurance-quoting assistant on Claude Sonnet 5.5 condenses old messages while resending the newest ones unchanged. The developer has already replayed a frozen set of conversations with `drop_block`, the setting that discards `thinking` blocks whose history changed, and recorded score, token usage and drop count. She wants a way to shorten conversations that doesn't rewrite what was already sent.

The `compact-2026-09-04` beta on the Claude API, called on-demand compaction, fits this goal. It gives keep-tail compaction and background compaction an append-only form, which neither has on the client side without it. That matters for preserved thinking, which ties each block's `signature` to the preceding conversation.

Treat the beta's form as one more scheme to measure. Her existing `drop_block` run is the before number. She replays the same inputs with the new form, again with `drop_block` set, and compares scores, tokens and `prefix_binding_mismatch` entries.